**`/api/v2/databases`, `/api/v2/folders` and `/api/v2/embeds` in Confluence Cloud**

These three Confluence Cloud v2 REST resources each accept a `POST` that creates an item. The databases endpoint makes a Confluence database, the folders endpoint makes a folder, and the embeds endpoint makes a Smart Link (embed) in the content tree. The API reference in the confluence plugin of Anthropic's claude-tag-plugins repository also lists fetch and delete by ID for databases and folders.

```
POST       /api/v2/databases       {"spaceId","title","parentId"}
GET/DELETE /api/v2/databases/{id}
POST       /api/v2/folders
GET/DELETE /api/v2/folders/{id}
POST       /api/v2/embeds          {"spaceId","title","parentId","embedUrl"}
```